**Holding every tool call for human sign-off from day one**

For a brand-new agent whose tool calls should pause until someone says yes, the create request carries the approval settings. In the beta of Claude Managed Agents on Amazon Bedrock, the toolset-wide setting is not enough, because per-tool entries can name their own policy. Put `{"type": "always_ask"}` on each such `configs` entry (C# and Go: `Configs`), and also in `default_config.permission_policy`, which Java and PHP spell `defaultConfig.permissionPolicy` and C# and Go spell `DefaultConfig.PermissionPolicy`.